The `POST /meeting-webhook` route appears in the "Minutes Calculation for Billing" guide of the partner-built Zoom plugin in anthropics/knowledge-work-plugins. It is an Express handler for webhook-based Meeting SDK usage tracking. The route parses the body with `express.json()`, reads `event` and `payload`, and switches on `event` across four meeting events before replying with HTTP 200.

```javascript
app.post('/meeting-webhook', express.json(), (req, res) => {
  const { event, payload } = req.body;
  
  switch (event) {
    case 'meeting.started':
      handleMeetingStarted(payload);
      break;
    case 'meeting.ended':
      handleMeetingEnded(payload);
      break;
    case 'meeting.participant_joined':
      handleMeetingParticipantJoined(payload);
      break;
    case 'meeting.participant_left':
      handleMeetingParticipantLeft(payload);
      break;
  }
  
  res.status(200).send();
});
```